**Q: Which filter shows retired MCP tunnels in the Claude Console?**

Either of two: **Archived** or **All**. An archived tunnel remains visible on the MCP tunnels page (`platform.claude.com/workspaces/default/resources/mcp-tunnels`) when the list is filtered by one of those values. Tunnels are workspace-scoped, so also check that the sidebar workspace picker is set to the workspace that holds the tunnel you're looking for.

An MCP tunnel on Claude Platform routes traffic to MCP servers in your private network, and the feature is in research preview. An archived one no longer does that job: it stopped accepting connections when it was archived, and archiving is permanent.